**The Legal Plugin for Claude: An Overview**

Legal is a plugin in the Claude marketplace, listed at claude.com/marketplace/plugins/legal and aimed at in-house legal teams. According to its listing, it speeds up three recurring kinds of work: contract review, the triage of NDAs (non-disclosure agreements) and compliance workflows. It also helps lawyers draft legal briefs, organize precedent research and manage institutional knowledge.

Four groups are named as the intended users. They are commercial counsel, product counsel, privacy/compliance teams and litigation support teams.

The automation covers five areas: contract review, NDA triage, compliance workflows, legal briefings and templated responses. Each of these can be configured to the organization's playbook, meaning its own set of standard positions, and to its risk tolerances.

Under the heading "What's included", the listing shows six skills, each a named capability for one type of task:

- `brief`
- `compliance-check`
- `legal-response`
- `legal-risk-assessment`
- `meeting-briefing`
- `review-contract`

One condition applies to everything the plugin produces. The listing states: "All outputs should be reviewed by licensed attorneys." A flagged contract, a sorted NDA, a briefing and a templated reply all fall under that instruction, whichever skill or command generated them.